Terracotta or amber highlights on a warm off-white page are a recognizable signature. Add a serif headline face (Fraunces, Georgia or Playfair) and a few words accented in italics, and the set is complete. The background shade sits around `#F4F1EA`. Together these choices make up the default house style of Claude Opus 4.8, a model with strong design instincts that returns to this combination consistently.